For a team demo, Kwame wants to type one sentence and end up with working code plus tests. His current script splits the job into separate prompts and saves each answer to disk by hand.

With Claude's Text Editor Tool, a single request is enough. Kwame runs a Claude 4 or later model with tool version `text_editor_20250728` and asks: "write a function to calculate pi to the 5th digit in main.py, then create a test.py file to test it." Claude reads the existing file, adds the new function, creates the test file and writes the tests, all automatically through text editor commands.

Each step reaches Kwame's application as a tool use request, a message asking for a file operation. His own code has to handle `view`, `str_replace`, `create` and `insert`, since only the tool's JSON schema is built into Claude.